A company profile slide deck for a pitch book needs the top 5 shareholders and their percentage stakes, a percentage split by product and/or geography, and year-over-year growth rates. It also needs valuation figures (market cap, enterprise value, EV/Revenue, EV/EBITDA, P/E) and a ±3-year span of revenue, EBITDA, margins, earnings per share and free cash flow. That list is the "Required Metrics" of fsi-strip-profile, a skill in the investment-banking plugin of Anthropic's anthropics/financial-services repository.